# The shape of a Get Connector Usage row

Get Connector Usage is the Claude API analytics endpoint that reports how an organization's members use connectors such as `atlassian` or `github`. It is served at `GET /v1/organizations/analytics/connectors`, is available to organizations on a Claude Enterprise plan, and requires an API key with the `read:analytics` scope. An `anthropic-version` header is accepted but optional. The response holds a `data` array of `AnalyticsConnectorActivity` objects, and each object gathers one connector's per-product metrics, user counts, authentication counts and tool-call counts.

The per-product metrics measure reach in the unit that suits each product. Claude.ai is measured in conversations, so `chat_metrics.distinct_conversation_connector_used_count` gives the number of distinct conversations in which the connector was used. Claude Code and Cowork are measured in sessions, so `claude_code_metrics` and `cowork_metrics` each contain `distinct_session_connector_used_count`.

Office Agent activity sits one level deeper. The `office_metrics` object has four keys, `excel`, `outlook`, `powerpoint` and `word`, and each holds its own `distinct_session_connector_used_count` for distinct Office Agent sessions in that Office product.

All of these conversation and session counts share two caveats. In date-range mode, which a request enables with `starting_date`, they are approximate, with typical error under 2%. On aggregated rows where a distinct count cannot be computed, they are null.

One more object, `chat_cowork_unified_metrics`, is optional. Chat and Cowork unified is the arrangement that puts Cowork's features inside claude.ai chat, and this object records connector use while members had it turned on, divided into chat conversations and Cowork sessions. Where Chat and Cowork unified is not available, the field is left out of the response. In date-range mode, a count inside it is null where it cannot be computed.